**Is there a Claude browser extension, and can admins govern it?**

*People on my team keep asking for Claude in their browser. I figured any extension would be a purely personal install that admins have no handle on, so I've been saying no.*

The extension exists and is called Claude in Chrome. Your assumption about governance doesn't hold: Claude in Chrome has both permissions and admin controls, so it isn't outside an administrator's reach. Anthropic also provides guidance on setup, safety best practices and troubleshooting for the extension, plus a video walkthrough you can share with your team. Review the permissions, admin controls and safety practices before you decide how to roll it out in your organization.